**Q: I edited my system prompt and recreated the message thread with the full history, as intended, but the create request itself returned a 400. Why might that be?**

Earlier thinking blocks are a likely cause. Message threads (beta, Claude Messages API) require a new create request to change `system` or `tools`. On certain models that change makes the `thinking` and `redacted_thinking` blocks already in the history invalid, and the create request can then fail with a 400. The affected models are Claude Fable 5.2, Claude Mythos 5.2, Claude Fable 5.1, Claude Mythos 5.1, Claude Opus 5.6, Claude Opus 5.5, Claude Sonnet 5.6, Claude Sonnet 5.5 and Claude Haiku 5.5. Sending the history without those blocks avoids the error.